A designer laying out investment publications is unsure how much text and how many pictures belong on each page of a stock report. She has seen drafts with all the graphs bunched at the back.

The initiating-coverage skill in Anthropic's equity-research plugin (anthropics/financial-services repository) states a view on this. According to the skill, good equity research reports are text-dense with lots of illustrating images, at 60-80% page coverage and 1+ chart per page. Task 5 (Report Assembly) applies that principle by telling Claude to create a text-dense report with charts interspersed every 200-300 words. The supply comes from Task 4 (Chart Generation), which produces 25-35 charts. All of them are embedded, inline and throughout the Word document. The designer can check a finished report by looking for at least one chart on each page.